Volunteers at a community language exchange join conversation sessions from whatever computers they own, some of them old. The developer who maintains the site wants unsupported browsers turned away at the start.

For the web Zoom Video SDK, the Session Join Pattern example in the Zoom plugin, a partner-built Claude plugin in Anthropic's knowledge-work-plugins repository, shows an optional check placed after the client is created and before `client.init()` runs. `ZoomVideo.checkSystemRequirements()` returns an object with `video` and `audio` flags, and the example throws "Browser not compatible" if either one is false.

```javascript
client = ZoomVideo.createClient();

const compatibility = ZoomVideo.checkSystemRequirements();
if (!compatibility.video || !compatibility.audio) {
  throw new Error('Browser not compatible');
}
```

The example describes the client from `ZoomVideo.createClient()` as a singleton, meaning there is a single instance, and marks its initialization function "call once". The developer puts the check inside that one-time setup.